A student finishing a capstone project has joined a Zoom video session from her WinForms app, but she doesn't know what to do at the moment each camera frame arrives.

The WinForms wrapper in the UI Integration Guide for Zoom Video SDK Windows (Zoom plugin, anthropics/knowledge-work-plugins) handles it in `VideoPreviewHandler::onRawDataFrameReceived`. The native handler keeps the managed `ZoomSDKManager` in a gcroot reference, `m_managedHandler`:

```cpp
void onRawDataFrameReceived(YUVRawDataI420* data) override {
    ZoomSDKManager^ handler = static_cast<ZoomSDKManager^>(m_managedHandler);
    if (handler && data) {
        // Convert YUV to Bitmap
        Bitmap^ bitmap = handler->ConvertYUVToBitmap(
            data->GetYBuffer(), data->GetUBuffer(), data->GetVBuffer(),
            data->GetStreamWidth(), data->GetStreamHeight(), ...);
        
        // Fire managed event
        handler->OnPreviewVideoReceived(bitmap);
    }
}
```

The method first casts the gcroot back with `static_cast<ZoomSDKManager^>` and checks that both handler and data are non-null. It passes the Y, U and V buffers, the stream width and the stream height to `ConvertYUVToBitmap`, then fires the managed event through `OnPreviewVideoReceived(bitmap)` so that C# receives the picture.